**Worked Example: A Student's Week with the Goony Plugin**

This example follows a hypothetical student using Goony, a weekly planner plugin from the Claude marketplace. Each behavior shown is one that Goony's marketplace listing describes.

**Describing the week.** The student writes to Claude casually, as if texting a friend, and mentions classes, work shifts, gym visits, a dinner with friends and a large assignment due at the end of the week. By the listing's account, Goony adds the tasks and fixed events, divides the large assignment into study sessions, and places those sessions around the classes, shifts, gym time and dinner.

**Asking for the next step.** With some free time between commitments, the student types "what should I do now?" Goony's answer, the listing says, comes from the student's real calendar.

**Reporting a missed activity.** Midweek, the student says "I skipped the gym." Goony responds by re-planning the rest of the week.

**Reporting an overrun.** The next day, the student writes "the pset took an extra hour," using "pset" as shorthand for a problem set. A message like this also leads Goony to re-plan the days that remain.

**Checking the plan outside the chat.** The student opens goonyai.com on a phone. Everything planned with Goony appears on that site as well, and it can be viewed on a laptop too.